**Worried about losing memory file changes when our self-hosted Claude Managed Agents worker (Python SDK) shuts down. What's the safe way to stop it?**

Cancel the worker's asyncio task instead of killing the process. Cancellation gives `EnvironmentWorker` the chance to stop the work item it has in flight and upload changed memory files before it exits.

Start `worker.run()` as a task, point the `SIGINT` and `SIGTERM` handlers at `task.cancel`, and suppress the resulting `CancelledError` while awaiting. With `asyncio`, `contextlib`, and `signal` imported and `worker` already built, put this inside your async function:

```python
task = asyncio.create_task(worker.run())
loop = asyncio.get_running_loop()
for signum in (signal.SIGINT, signal.SIGTERM):
    loop.add_signal_handler(signum, task.cancel)
with contextlib.suppress(asyncio.CancelledError):
    await task
```

Both signals then trigger the orderly shutdown. Self-hosted workers for Managed Agents are in beta.